**Claude Sonnet 5 scales reply length to the task**

Claude Sonnet 5 matches the length of a response to how complex the task is, instead of holding one fixed verbosity. Simple lookups usually get shorter answers, and open-ended analysis usually gets longer ones. A product that depends on a certain style or verbosity might need its prompts tuned. To reduce verbosity, a prompt could include:

```text
Provide concise, focused responses. Skip non-essential context, and keep examples minimal.
```